Logs from a brewery-management app's refactoring agent, which runs on Claude Opus 5.5, show a pattern: it reworked the batch-scheduling module several times without asking for a second opinion, and each time a plan would have saved the rework.

The agent already has the advisor tool (beta, header `advisor-tool-2026-03-01`), which lets the working model, called the executor, consult a stronger advisor model mid-generation. For an Opus executor that under-calls on a given workload, Anthropic provides a short checkpoint block to add to the system prompt. It asks for a consult on design, architecture, and risk questions, and before the first state-changing action.

The brewery's logs are the evidence that justifies adding it. Opus executors typically call at an appropriate rate unprompted, so the block is not a default. Add it only after observing Opus skip the advisor on tasks where a consult would have helped.